**I edited `compose.config.yaml` for self-hosted Claude Managed Agents and restarted. The command exited without errors, so I'm done, right?**

Not yet. The Docker Compose restart succeeds even when the server can't start, so a clean exit tells you nothing about whether your new settings work. Applying a change to the settings file takes two steps. From the directory that holds `compose.config.yaml`, restart the `cma-server` service:

```bash
docker compose restart cma-server
```

Then look at the service's status:

```bash
docker compose ps cma-server
```

You want that output to show `healthy`. Treat the change as applied only after you see it, because a mistake such as an unknown key in the file keeps the server from starting.